When tidying `~/.claude/`, you may find extra Claude Code files beyond the standard application data such as transcripts, debug logs and prompt history; which ones exist depends on the features you use. Among these extras, caches and lock files can be deleted safely. State files shouldn't be. Leave background session state in `jobs/` and `daemon/`, subagent memory in `agent-memory/`, and your login credentials in `.credentials.json`.